**Q: I've heard TreppMCP is one connector for Trepp's research and analytics as well as its raw data. Correct?**

Yes. Trepp describes the TreppMCP connector, which is listed on the Claude marketplace, as "a single gateway" to three layers: its data, its knowledge and its analytics. The data layer covers commercial properties, loans, deals and bonds. Knowledge means Trepp's research, market commentary and methodology, and analytics includes benchmarking, comparables and cash flow analysis. Trepp says this is the same intelligence relied on by five kinds of market participant: lenders, investors, servicers, rating agencies and regulators.